The webhooks resource of the Claude Rust SDK, `client.beta().webhooks()`, has a `verify` method for incoming Claude Managed Agents (beta) webhook deliveries. It takes two arguments, the raw request body and the request headers, and it runs two checks on the delivery: one on its signature and one on its timestamp.

```rust
let event = client.beta().webhooks().verify(&body, &headers)?;
```

Of the cloud platforms' clients, only `platforms::aws` and `platforms::google_cloud` have the Managed Agents methods under `client.beta()`.